Credential protection in Claude Code cloud sessions works differently by environment type. In Anthropic-hosted environments, git credentials and signing keys stay outside the sandbox where the session runs. A proxy authenticates on the session's behalf, using scoped credentials. In a self-hosted environment, where sessions run on your organization's infrastructure, your deployment supplies the git credentials, and you configure git there.